**Does reasoning survive equally well in both directions when a conversation moves between Claude Haiku 4.5 and Claude Haiku 5.5?**

No, it survives in one direction only. Reasoning lives in thinking blocks, the content blocks that hold what the model worked out on earlier turns. When a Messages API conversation begins on Claude Haiku 4.5 and continues on Claude Haiku 5.5, that reasoning is kept.

The reverse switch loses it. Claude Haiku 4.5 can't read thinking blocks that Claude Haiku 5.5 produced, so the API drops them from any request addressed to Claude Haiku 4.5. No error reports the drop. Whichever way the conversation moves, keep sending its whole history.